An office assistant arranging a manager's journey has used the RailCore connector in Claude to find a train with confirmed seats, and now he wants to finish the purchase in the same chat. RailCore cannot do that. It cannot book, cancel or pay for tickets, and tickets are booked on IRCTC.

RailCore is independent and is not affiliated with IRCTC or Indian Railways. Its role is answering Indian Railways questions with live and timetable data, such as trains between stations, seats, fares and PNR status. The assistant therefore takes the train and class he found to IRCTC and books there. Afterwards he can return to Claude and use RailCore to check the PNR or track it for alerts.